An alarming line of output makes the developer of a library-book recommendation agent suspect a wrong server address. He had just tried to turn this file, `quickstart-agent.md`, into a working agent:

```markdown
---
name: Quickstart agent
model: claude-opus-5-6
tools:
  - type: agent_toolset_20260401
---

You are a helpful assistant.
```

The command was the right one. With the `ant` CLI pointed at a self-hosted Claude Managed Agents server, it creates an agent from the Markdown file:

```bash
ant apply --yes quickstart-agent.md
```

Its output opens with a warning that it `could not determine the organization and workspace`, along with a `404` error. After that, it creates the agent. On a server that he runs himself, such as the Docker Compose development stack, this warning is expected, so there is no address to fix because of it. He can move on to starting a session.